`vault_ids` is plural and typed as an array, so the brackets in `[vault.id]` stay even for a single vault. Passed to `client.beta.sessions.create` in the TypeScript SDK, it lets a Claude Managed Agents (beta) session attach one vault or several. Each vault contains credentials for the MCP (Model Context Protocol) server URLs declared on the agent.

```typescript
const session = await client.beta.sessions.create({
  agent: agent.id,
  environment_id: environment.id,
  async_tools: { type: "enabled" },
  vault_ids: [vault.id],
});
```